If a call to remove a Connector Request Block comes back `404` as though no such route existed, check the `anthropic-beta` header. The value `ce-connectors-2026-09-16` has to be sent in it on each request, and the Claude API treats a request without it as if the endpoint were absent. The requirement applies to Delete Connector Request Block (`DELETE /v1/organizations/connector_request_blocks/{directory_connector_id}`), in the beta Connectors API for Claude Enterprise organizations without HIPAA readiness enabled. A connector that is not blocked returns `404` too.